The `ant` binary, the Claude Platform CLI, lands in the Go bin directory when it is installed with `go install`. By default that directory is `$HOME/go/bin`, and it is `$GOPATH/bin` when GOPATH is set. Running `go env GOPATH` prints the base directory. If the shell cannot find `ant` afterward, put the bin directory on the PATH by adding this line to a shell profile such as `.zshrc` or `.bashrc`:

```sh
export PATH="$PATH:$(go env GOPATH)/bin"
```